A question about a recorded Cypress Cloud run, or about a run URL that a user shares, can be answered with tools from the Cypress Cloud MCP server, provided those tools are available. The Cypress plugin in Claude's marketplace includes a skill for exactly that situation, drawing on the MCP tools to answer from recorded data. It is called `cypress-cloud-mcp`.